**Your permission mode can bring back prompts in the sandbox**

A sandboxed Bash command may be questioned or blocked in Claude Code because of the permission mode the session is in, even after you turn on auto-allow. Ordinarily that sandbox mode lets the majority of sandboxed Bash commands through unprompted. Two permission modes are on the list of exceptions: plan mode and auto mode. Despite the similar name, auto mode is a permission mode and is not the same thing as the sandbox's auto-allow.